A controller closes out October's Claude spending for a Claude for Government tenant. He wants proof that the whole month is in the numbers, and he once saw a rerun come back slightly higher than the total he had reported.

His report reads the Analytics API with a tenant usage key (beta), which covers usage and estimated cost across organizations. The response field `data_refreshed_at` answers the first concern. It is a midnight UTC, or `null` when no day in the range can be read yet. Every day in the range is included once it is at or after the `ending_at` he sent. With `ending_at=2026-11-01T00:00:00Z`, this value passes:

```json
"data_refreshed_at": "2026-11-07T00:00:00Z"
```

A day's figures can still rise after that point, so he should keep a copy of the figures he reports.